A product manual saved as a PDF can be sent to the Claude API together with a request for a summary. With the Claude Java SDK, first describe the PDF as a `DocumentBlockParam`, adding a title only if one is wanted. Next, list that block and the instruction text side by side in one user message, which is what `.addUserMessageOfContentBlockParams(...)` builds.

```java
DocumentBlockParam manual = DocumentBlockParam.builder()
    .source(UrlPdfSource.builder().url("https://...").build())
    .build();

// on MessageCreateParams.builder()
.addUserMessageOfContentBlockParams(List.of(
    ContentBlockParam.ofDocument(manual),
    ContentBlockParam.ofText(TextBlockParam.builder().text("Summarize this").build())))
```